To get the tools of a Model Context Protocol (MCP) server from Python, a client wrapper class relies on the MCP Python SDK's session, its connection to the server. The session's built-in method gives back a result object with the tools inside it, so the wrapper returns `result.tools` instead of the whole result. The SDK's built-in method and the wrapper's async method share one name, `list_tools()`:

```python
async def list_tools(self) -> list[types.Tool]:
    result = await self.session().list_tools()
    return result.tools
```